Rejected, again. A board game café's Go service tallies rentals by letting executed code call a shelf lookup tool, and the follow-up request carrying the lookup result keeps bouncing. The developer has rechecked the tool schema three times, yet the follow-up's `Container` field is empty.

The empty field is enough to cause it. With programmatic tool calling on the Claude API (a tool with `AllowedCallers` set, declared beside `CodeExecutionTool20260120Param`), the request after a pending `ToolUseBlock` must pass the container id. The API rejects a request that omits it.

The Go SDK models `Container` as a union, `anthropic.MessageCreateParamsContainerUnion`, and the id travels in the `OfString` variant:

```go
id := response.Container.ID
next.Container = anthropic.MessageCreateParamsContainerUnion{OfString: anthropic.String(id)}
```

Here `next` is the follow-up `anthropic.MessageNewParams`. Its user message has its own rule as well: only `tool_result` blocks are allowed in it.